A "setting pin" is the QuickDesign skill's name for a line in a video prompt that handles location continuity across the segments of a multi-segment video. It takes this form, with the placeholder filled by concrete details of the scene:

```
"in the same exact setting throughout — <specific scene tokens>"
```

The skill, part of the anthropics/claude-plugins-community GitHub repository, places the pin at the end of each segment's prompt. Its job is location only; props and accessories are left to the segment's action description.